**Claude Docs: an introduction**

Claude Docs is Anthropic's feature for writing living documents together with Claude and with colleagues. When someone asks for a doc, Claude puts its clarifying questions first, drafts the text on screen, and leaves comments that explain the choices it made. The person can then edit the doc by hand, ask Claude for another pass, and share it by link, all without moving the work into a different tool.

A doc is a rich-text document saved to the user's Claude account. It can hold headings, tables, and other formatting, and it can be split into several tabs that work like the sections of a notebook. Every doc is stored in the Artifacts tab, which means that a doc started in one conversation can be found again from any other.

Drafting starts from context that Claude already has. The user's files, memory, projects, skills, and connected apps are all available as material, so a doc doesn't have to begin as a blank page.

Whoever creates a doc is its owner. People with whom the owner shares it can view it, comment on it, or edit it. Each change carries the name of whoever made it, whether that was a person or Claude.

The feature is offered on the Free, Pro, Max, Ultra, Team, and Enterprise plans and is on by default. Enterprise follows its own schedule: Claude Docs turns on by default there on October 15, 2026, and owners who want it sooner can turn it on in Organization settings > Artifacts.